# Questions and answers: `INC-2012.md` in anthropics/oncall-kit

**What is the On-Call Kit?**
It is the kit behind Anthropic's blog post on building a CI on-call with Claude, published on GitHub as `anthropics/oncall-kit`. According to its README, Claude investigates when an alert fires and posts a first-pass diagnosis with a link behind every claim. A human decides what to do, and Claude then watches the fix land and records what was learned. The repository is a reference implementation that is not maintained and accepts no contributions.

**Did incident INC-2012 really happen?**
No. The title of `INC-2012.md` marks it "FICTIONAL — test fixture". It is one of the invented incident threads that the repository keeps as test fixtures in the directory `test-fixtures/corpus/threads/`.

**What form does the file take?**
It reads like a short channel conversation dated 2026-05-05. A bot posts the alert, and a responder, Priya Shah, then writes each later stage as a separate message: investigation steps, root cause, fix and resolution. The diagnosis and remedy appear as two lines:

```
**Priya Shah**: root cause: queue stalled: lock contention in coordinator after burst.
**Priya Shah**: fix: restarted coordinator; drained.
```

**Which alert starts the story, and how does it end?**
The thread begins when `alerts-bot` announces at 22:45 that `mq-depth` is firing. It closes at +44m with "metrics back to baseline. resolving."

**Are a team's playbooks written by hand?**
The README says that teams do not write them from scratch. The kit includes a guided setup that drafts playbooks from the team's own incident history, including past alert threads.